Each workflow run in Claude Managed Agents (beta) is carried out by the server in the background. The workflow is a program that the session's agent wrote to run many agents, and the server executes it as one run. While that happens, the agent that the session runs may go on working, may end its turn, and may check on the run. One session can have several runs open at the same time.